**Rewriting an event in a Claude Code mod**

Rewriting is the hook pattern that changes what Claude Code acts on. A mod's hook, its handler for a named event, calls `next` (the next handler) with a modified copy of the event `e`. This JavaScript example rewrites the `prompt.submit` event so that the prompt is trimmed before it is sent:

```javascript
on('prompt.submit', async ($, e, next) => {
  return next({ ...e, text: e.text.trim() })
})
```

When the prompt was typed as plain text, both the later handlers and Claude receive the trimmed version.